**I assumed checking Claude's edits in the desktop app was entirely my job. Is reading the diff myself the only option?**

It isn't. In Claude Code Desktop, the Code tab of the Claude desktop app, you can ask Claude to review the changes itself. Enter this in the prompt box:

```
/code-review
```

Your own review is still available. After Claude edits files, an indicator such as `+12 -1` appears, and clicking it opens the diff view, where you go through the modifications file by file and comment on specific lines for Claude to revise. The `/code-review` command has Claude do the reviewing, and the diff view lets you do it, so you can use either or both before you commit.